The Claude-powered marketing self-review tool built by Anthropic's legal team shortened marketing review turnaround from two to three days down to 24 hours, according to an article Anthropic published in December 2025. When content is submitted for formal review, it is triaged to the right lawyer with issues already flagged. A lawyer remains involved. "I still read the blog post. I'm still reviewing the work," said Mark Pike, Associate General Counsel. "But this is helping us move with more speed."